**We're consolidating several bots into one big agent on Claude Managed Agents. How much can a single agent definition hold?**

Four collections passed to `agents.create()` have ceilings:

| Field | Maximum |
|---|---|
| `tools` | 256 |
| `mcp_servers` | 20, each with a unique name |
| `skills` | 500 |
| `metadata` | 16 key-value pairs |

Metadata has size limits too: a key can be at most 64 characters and a value at most 512. When merging bots, check the MCP server connections carefully. If two of the old bots each named a server `github`, those entries can't both keep that name on the combined agent. Count the metadata pairs as well, since 16 is the smallest of the four caps.